**Q: We already run an ingress that terminates TLS. I was under the impression the Claude apps gateway has to be deployed with Docker Compose. Is that right?**

No. With a TLS-terminating ingress in place, you can skip Compose and start the Claude apps gateway straight from the `claude` binary, which includes the server:

```bash
claude gateway --config gateway.yaml
```

Two settings in `gateway.yaml` need to match that layout. Set `public_url`, under `listen`, to the ingress origin. Then bind `listen` to a loopback or cluster-internal address. The gateway server runs only on the native Linux binary, with macOS usable for local development and Windows unsupported as a server platform. It also still needs its PostgreSQL database.